Ramp limits explain why the Claude API can return a 429 error to an organization that is within its input tokens per minute (ITPM) and output tokens per minute (OTPM) rate limits. A ramp limit restricts the growth rate of the organization's token usage on a model. A sharp increase in usage sets it off, and a burst of requests packed into a few seconds can qualify as one. Any Claude model can have ramp limits.